A payroll vendor's reviewer flags a handler that raises an exception on any job outcome it hasn't seen before. The job is a dynamic workflow run in Claude Managed Agents (beta), whose outcome arrives as `result` on `workflow_run.status_ended`, and two of its value sets can grow.

The handler should branch on `result.type` first, as in this Python sketch:

```python
def outcome(result):
    if result["type"] == "error":
        err = result["error"]
        print(err["message"])
        known = {"timeout_error", "program_error",
                 "thread_limit_error", "unknown_error"}
        return err["type"] if err["type"] in known else "generic failure"
    if result["type"] in ("completed", "stopped"):
        return result["type"]
    return "ended some other way"
```

An unfamiliar `result.type` means the run ended some other way. An unfamiliar `result.error.type` is a generic failure, with `result.type` still `"error"`. Logging `result.error.message` is safe: it is a short sentence written by the server and holds no content from the run.